**Making Claude Code exit on its own when idle**

Automated workflows and SDK-mode scripts can have Claude Code quit by itself once its query loop has gone idle. The delay between going idle and the automatic exit is configurable, and it is measured in milliseconds, so `10000` means ten seconds. The environment variable that carries this value is `CLAUDE_CODE_EXIT_AFTER_STOP_DELAY`.

```json
{
  "env": {
    "CLAUDE_CODE_EXIT_AFTER_STOP_DELAY": "10000"
  }
}
```